A plan made before any tool has run rests on no tool results at all. Claude Sonnet 5.6, like other supported Claude models, can stop after a tool returns, reason about the output, and only then choose between another call and a final answer. The agent's course therefore follows its findings. Claude Platform calls this between-call reasoning interleaved thinking.